Marcus runs security for an engineering company. His current approach to material that should never be sent to Claude is a reminder in the onboarding slides plus a short deletion schedule to clear it out afterward. He would rather stop it before it arrives.

Inference hooks fit that goal in a Claude Enterprise rollout. Every prompt from Claude chat, Cowork and Claude Code goes to a server that the organization's security team, or their vendor, operates. That server makes an allow-or-deny decision before Claude answers. Content that shouldn't reach Claude at all is blocked at the door instead of being governed by retention after the fact.

Marcus can bring inference hooks as a proposal to the retention conversation with the data-governance policy owner. The help center's Inference hooks overview covers what they are and who can turn them on.